**Allow self-hosted environments** is the setting that enables Claude Code self-hosted environments, which run cloud sessions on infrastructure the organization operates. It is on the **Cloud environments** admin page at claude.ai/admin-settings/cloud-environments, and an Owner turns it on. The feature is off by default and is in public beta for Team and Enterprise organizations. Turning it on requires cloud sessions to be enabled for the organization.